Local tools and custom servers in a Claude Code plugin are best served by a Model Context Protocol (MCP) server whose transport is a process and whose authentication comes from environment variables. In the quick reference of the mcp-integration skill, part of the plugin-dev plugin in anthropics/claude-plugins-official, that type is called stdio. The skill's filesystem example is a server of this kind:

```json
{
  "filesystem": {
    "command": "npx",
    "args": ["-y", "@modelcontextprotocol/server-filesystem", "/allowed/path"],
    "env": {
      "LOG_LEVEL": "debug"
    }
  }
}
```